Yuki is still polishing a tool that lets Claude send audio clips to her podcast-editing service. The connector isn't in the Connectors Directory yet, and she'd like the storage cleared now for private trials, assuming that clearance would apply to her alone.

Her tool depends on file transfers for Claude connectors, an experimental feature, and Anthropic approves a listing's file hosts (where Claude sends or gets files) before Claude transfers anything for that listing. Approval belongs to a listing, so if a connector isn't listed yet, the developer submits it first and then requests host approval.

The approval won't be private. Approved hosts work for everyone who uses the connector and has file transfers. To keep the unfinished tool away from real users, Yuki should show her file tools only to her test accounts until she's ready to launch.